**Postmortem exercise: an eval bill far above its forecast**

This is a hypothetical incident for practice. A team evaluated an agentic Claude app with a model as judge, and the full run cost much more than they had announced.

**How the forecast was made.** An engineer took the median request size from production logs, multiplied it by the number of cases, and priced input and output tokens.

**Finding 1: wrong data.** Historical logs and dataset medians are routinely off by 2-4×. They don't capture the mode flags, cache state, agentic turn count or retries that the eval itself runs with. The only valid basis is the actual `usage` recorded by a pilot, a trial run of the eval on a few inputs.

**Finding 2: missing tokens and no spread.** The judge's input and output were left out, although a model-graded eval must add them to the app's input and output for each case. The forecast also gave a single number. Tokens per case should appear as `min / median / max`.

**Finding 3: unpriced fields.** Cache activity was treated as free. Each `usage` field needs a price: the model's listed rate for base input and output, 1.25× the input price for cache writes, and the model's own cache-read rate for reads. That last rate is not the same across models.

**What a correct forecast would have allowed.** Shown a realistic total in advance, the team could have accepted it or pulled one of three levers: a cheaper judge model, more aggressive caching, or an input set trimmed to the cases that discriminate between versions of the app.